Admin API keys became readable, updatable, deletable and listable in the Anthropic Go SDK with version 2.22.0 on 2026-12-14. That version also added the `key_type` field and let the API key list be filtered by type and principal. Deletion did not last: version 2.26.0, released on 2026-12-21, removed the endpoint that deletes Admin API keys.